# How to repair `claude-lock.json` problems in the self-hosted sandbox demos

In the self-hosted sandbox demos of anthropics/claude-quickstarts, `ant apply --yes .` creates a demo's agents, environments and memory stores and writes their IDs to `claude-lock.json`. The steps below cover a lockfile that is misplaced, was written with other credentials, or doesn't cover the user's resources.

1. **Check where the lockfile lives.** If `start.sh` says `no environment ID` while `ant apply` reports `Everything is up to date`, the first apply ran from another directory, such as the repo root. Later runs of `ant apply` walk up the tree and adopt the lockfile there, but the scripts read only the one beside them.
2. **Inspect its keys.** They must read `./agents/...`. If they do, move the file into the demo directory.
3. **Rebuild if the keys carry a longer path.** Run `ant apply --prune` from the directory where the lockfile was created to archive those resources, then apply again from the demo directory.
4. **Match the credentials.** The message `tracks resources on workspace X, but the credentials in use target Y` means a different `ant` profile or org wrote the lockfile. Pass that profile with `--profile`, or delete the lockfile so that new resources are created in the current workspace.
5. **Handle an older setup separately.** A `docker/` or `docker-memory/` demo set up earlier with `agents/setup.sh` has `CLAUDE_*_ID` lines in `.env`. Its environment and key keep working, because `start.sh` still honors `CLAUDE_ENVIRONMENT_ID`. `ant apply` can't adopt those resources, though. Either keep them and read the agent and store IDs from `.env` for `sessions create`, or archive them in the Console, run `ant apply .` fresh and mint a key for the new environment.